**On-call triage: is this expected after Enterprise Frontier Safeguards went on?**

Use this list when reports arrive after your company enables Enterprise Frontier Safeguards (EFS) for a Claude Platform workspace that carries customer traffic.

**"Our Claude Managed Agents session won't take another message."** This is expected. Existing sessions stop accepting new messages once EFS is on, and the workspace refuses new sessions. Some other features are refused as well.

**"A new batch was refused."** Check whether the organization has Legacy Zero Data Retention (ZDR). If it does, the refusal is expected.

**"The prompts and responses from a batch aren't in our bucket."** In an organization without Legacy ZDR, Anthropic keeps batch prompts and responses outside your bucket.

**"Could early Sealed Safety Data be missing from the bucket?"** It could. Until the bucket change takes effect, that data might go to Anthropic-managed storage, which is why real traffic should wait for confirmation of the change.

**"Access Transparency shows nothing."** Look at the clock. This feature records when Anthropic personnel access covered data, and it might record nothing during the first 2 hours after it turns on.

**"Can we switch Access Transparency off again?"** No. Enabling EFS turns it on permanently for that workspace.

**"A customer who isn't eligible for EFS starts tomorrow."** This one needs action today. Create a separate workspace with EFS off and Human Review on before serving them. Human Review is an Anthropic team's review of what safety monitoring finds, and the EFS workspace runs without it. The second workspace is optional for a company whose customers are all eligible.